# Shift handover: Helm install `tunnel-lab`, connect token switch half finished

**Context.** We're moving our Claude Enterprise MCP tunnel to a new connect token, the credential that the tunnel client reads. This install uses Helm, and we create the token's Secret ourselves. The standard Helm commands assume `values.yaml` and the name `mcp-tunnel`. Ours is called `tunnel-lab`, so that name replaces `mcp-tunnel` in every step and command, including those on linked pages.

**Done so far.** I stored the new token in a new Secret, leaving the existing one alone:

```bash
(
  printf 'Connect token: '; read -rs TOKEN; echo
  [ -n "$TOKEN" ] && printf %s "$TOKEN" |
    kubectl -n tunnel-lab create secret generic "tunnel-connect-$(date +%Y%m%d%H%M)" \
      --from-file=connect-token=/dev/stdin
)
```

My first attempt had an empty paste and created nothing, as the `[ -n "$TOKEN" ]` guard intends. On the second attempt, `kubectl` printed the Secret's name, which is in the ticket beside the old one. I set the new name in `tunnel.connectTokenSecret` and applied the change.

**Your next step.** Once the old pods are gone and the new ones are Ready, list the Secret that each pod reads:

```bash
kubectl -n tunnel-lab get pods -l app.kubernetes.io/instance=tunnel-lab,app.kubernetes.io/component=gateway \
  -o jsonpath='{..env[?(@.name=="TUNNEL_TOKEN")].valueFrom.secretKeyRef.name}'
```

Go on only when the new name is the sole name printed.

**Please don't** ask the Owner to revoke the old token yet. Our second install still uses it, and revocation disconnects an install that depends on the token. The Owner revokes it after both installs have switched.